Claude Haiku 4.5 has one possible role in the beta advisor tool: executor, the model that carries out the task. No executor accepts it as the advisor that supplies guidance, and it cannot advise itself. Claude Haiku 5.5 differs, since it is a supported advisor for five executors: Claude Haiku 5.5, Claude Sonnet 5, Claude Opus 4.6, Claude Sonnet 4.6 and Claude Haiku 4.5.